# Worked example: which internal addresses the built-in browser sends for checking

The built-in browser in Claude Desktop on third-party (3P) checks public website addresses against Anthropic's site safety list, the list that the Claude in Chrome extension also checks addresses against. Internal sites raise the question of what counts as public. The cases below assume Claude Desktop 20.24353.0 or later.

**Case 1: `wiki.acme.corp`.** This name has no public domain, so the built-in browser doesn't send the address.

**Case 2: `wiki.example.com`, found only at private IP addresses.** The name sits under a public domain, but the device resolves it to private addresses alone. The address isn't sent.

**Case 3: `wiki.example.com`, with a public IP address.** The site is internal, yet its name has a public IP address. The address is sent.

**Case 4: `wiki.example.com`, with the VPN off.** The device can't look the name up, so the address is sent. The outcome is identical when only the organization's proxy knows the name.

Cases 2 and 4 can describe one site at different moments, since the result follows what the device can look up.

When a check goes out, as in cases 3 and 4, the account ID in the retained log depends on how the app is managed. Only an app managed from the Enterprise Admin Console sends the check as a signed-in user. For an organization that doesn't use the console, such as one that configures the app through MDM, a local file, or a bootstrap server, the account ID stays empty.